**Q: I've run discovery before and I know I tend to hear what I want to hear. With a batch of interview notes in hand, how does Anthropic's Founder's Playbook suggest analyzing them?**

It describes two passes. First, run the full set of notes through Claude Cowork, the Claude product for longer knowledge work that pulls from many sources and produces something finished. Its job is to surface recurring themes, contradictions, and the strongest signals in both directions, for and against your hypothesis. Second, take that synthesized output back to Claude and ask it to flag where your own read of the data might be pattern-matching to what you want to hear rather than what's actually there. The second pass targets the tendency you describe.